"Where is the schema file I'm supposed to keep up to date?" A new maintainer of a Claude plugin marketplace has searched the CI setup for one and found nothing. At a previous job he spent hours reconciling a copied schema with the real thing.

No such file exists, because the `validate-plugins` action in anthropics/claude-plugins-community is designed for zero schema maintenance. The authoritative schema for marketplaces and plugins is the Zod definition inside the package `@anthropic-ai/claude-code`. On every run the action installs that package fresh and lets the command-line tool judge correctness. This is step 20, which runs on the full marketplace file:

```
claude plugin validate <marketplace.json>
```

Since the CLI itself performs the canonical check, the action neither vendors nor fetches a JSON Schema, and the maintainer has nothing to keep in sync.